**A Claude loop that reads one call per response, and the setting it repeats**

Anthropic's tool-using agent tutorial has a Python loop with a single tool, `create_calendar_event`, which handles just one tool call from each response: the first `tool_use` block it finds. Every request in that program, the one before the `while` statement as well as those in the loop body, carries an extra argument that turns parallel tool use off. That argument is `tool_choice`, with `disable_parallel_tool_use` set to `True`.

```python
tool_choice={"type": "auto", "disable_parallel_tool_use": True}
```

```python
tool_use = next(block for block in response.content if block.type == "tool_use")
```